# Pull request description: give the reviewer agent a CI status tool

**Context.** This repository declares Claude API resources as files and syncs them with `ant apply` (`ant` CLI 1.30.0 or later).

**What changes.** The code reviewer agent gains a custom tool, defined in a new file, `agents/tools/get_ci_status.json`:

```json
{
  "type": "custom",
  "name": "get_ci_status",
  "description": "Get the CI status of a pull request",
  "input_schema": {
    "type": "object",
    "properties": {
      "pull_request": {
        "type": "integer",
        "description": "Pull request number"
      }
    },
    "required": ["pull_request"]
  }
}
```

The frontmatter of `agents/reviewer.md` now loads it through a glob:

```yaml
name: Code reviewer
model: claude-opus-5-6
tools:
  - type: agent_toolset_20260401
    configs:
      - name: web_search
        enabled: false
      - name: web_fetch
        enabled: false
  - ./tools/*.json
skills:
  - ../skills/*
```

**Notes for reviewers.**

- The inline toolset entry and the glob share one `tools` list. Paths under `tools` name YAML or JSON files rather than resources. Each file holds a single tool or a list of tools, and `ant apply` inserts the contents where the path stands, here after the toolset.
- The tool file lives in `agents/tools/` on purpose. Placed directly in `agents/`, it would also be read as an agent, and `ant apply` refuses to insert such a file.
- `../skills/*` references every skill under `skills/`. Non-skill matches, such as a README, are skipped.
- If we later remove the last JSON file from `agents/tools/`, the glob line must go too, because a path or glob with no match is an error.

**Downstream effect.** Our nightly deployment points at this agent with the relative path `../agents/reviewer.md`. `ant apply` pins agent and skill references to the version it has just applied, so the run that updates the reviewer also updates the deployment. The deployment file needs no edit.